`zIndex` values in a Zoom Layers API layout should be kept in the 0-10 range, according to the Immersive Experiences guide in the Zoom plugin for Claude, which lists this among its performance considerations. The same list advises testing immersive layouts, the custom views that replace Zoom's gallery view, on lower-end hardware. The reason the guide gives for that testing is that "not everyone has a fast machine".